Three details are all that a construction project coordinator can remember about a meeting: it happened on a Tuesday early last month, the electrical contractor attended, and the subject was a delayed delivery. He needs to know who agreed to do what. The meeting is stored in Otter.ai's meeting intelligence platform.

Otter's MCP Server, listed as Otter.ai in the Claude marketplace, provides tools that fit each of those memories. It can find meetings by date, by participants or by topics, so the day, the contractor's name or the delayed delivery can each serve as a starting point.

After the meeting is found, the server's tools give access to three kinds of material: full transcripts, summaries and action items. The coordinator would look at the action items for the agreed tasks, read the summary for a shorter account, and open the full transcript to check the wording.